Halfway through refactoring a billing module, a freelance developer decides she wants to slow down and approve each change. She had launched Claude Code that morning with bypass permissions, and she now switches to plan mode, assuming it will check with her before touching files. Claude Code shows a warning:

```
Session was started with bypass permissions, so plan mode won't ask before most edits or commands
```

The deciding condition is how the session was started. In a Claude Code session started with bypass permissions, plan mode won't ask before most edits or commands, so switching to plan mode does not give her the approval step she expected. If she wants to avoid this behavior, she should start a new Claude Code session without bypass permissions and use plan mode there.